Every deployment script at a bike-share app's engineering team inherits whatever AWS region the laptop was last using. Their new bucket for Claude data lands in a region other than the one they entered in the Claude Console, and the Console's check rejects it.

The Amazon S3 CloudFormation template for Enterprise Frontier Safeguards (EFS) is deployed as it is, as one stack, with the region stated in the command:

```bash
aws cloudformation deploy --stack-name anthropic-storage-<RoleDigest value> \
  --region us-east-1 --template-file <this file> \
  --capabilities CAPABILITY_NAMED_IAM \
  --parameter-overrides OrganizationId=... BucketName=... RoleDigest=...
```

`RoleDigest` is the 20-character value that makes the stack's role names its own. The region is `us-east-1` unless the Console shows another, in which case that one goes in the command. A bucket anywhere but the region entered in the Console fails **Test setup**, the check to press after deploying. The Console's own command has the values filled in and may add options.